**Choosing the right email before downloading**

A Gmail search for contract attachments can return more than one candidate. In that situation Claude is supposed to show the user a brief list giving each message's subject, sender and date. Downloading waits until the user has been asked to confirm which email is the intended one. Both steps are written in `gmail-fetch.md`, a reference file of the contract-review skill in Anthropic's Small Business plugin.